**Code review flagged my 307 after the allow form in our Claude connector flow. I thought 307 was the safer, modern redirect?**

Not here. A 307 sends the form's contents on to the client, so what the person just submitted on your permission screen would reach the OAuth client. In sign-up with Claude from a connector (beta), use status 302 or 303 for every redirect that follows the form.

For the final redirect, send the browser to the `redirect_uri` from the authorization request that Claude originally sent you. Attach the authorization code that your own server issues and the `state` value from Claude's request. Do this only if you saved Claude's request less than 30 minutes earlier.